Before changing IAM grants to fix a failed call on Claude Models on Google Cloud (Anthropic managed), work out which kind of access is missing. When the organization has no access to the requested model, a different model must be chosen, and the sign is a 404 `not_found_error`. When `claude.googleapis.com` is disabled on the project, or the caller lacks `roles/claude.user` or `roles/claude.admin` (the latter being mandatory for organization-level routes), Google can reject the request, and it surfaces as a 403.